**SMS, token and MFA login failures in the Zoom Windows Meeting SDK**

Problems with an SMS verification code have two login codes in the Zoom Windows Meeting SDK: 7 for an error (`LoginFail_SMSCodeError`) and 8 for expiry (`LoginFail_SMSCodeExpired`). A badly formatted phone number is 9, `LoginFail_PhoneNumberFormatInValid`, and an invalid login token is 10, `LoginFail_LoginTokenInvalid`. A user who disagreed with the login disclaimer gets 11, `LoginFail_UserDisagreeLoginDisclaimer`. Required multi-factor authentication (MFA) is 12, `LoginFail_Mfa_Required`. A need for date-of-birth information is 13, whose identifier carries an unusual spelling, `LoginFail_Need_Bitrthday_ask`. Other issues use 100, `LoginFail_OtherIssue`. The Zoom plugin's Windows troubleshooting guide (anthropics/knowledge-work-plugins, v6.7.2.26830) records these values.